Storage destinations on Claude Platform on AWS can't be deleted once a workspace has used one for Enterprise Frontier Safeguards (EFS, beta) customer-owned storage. Because deletion isn't available there, an Amazon S3 bucket that workspaces have stopped using goes on showing **Draining**, the status for a previously used bucket. Organizations on that platform should plan on keeping both the bucket and Anthropic's access to it.